A board-game publisher has a rules-question bot calling Claude in production. Now a playtest-feedback sorter is joining, and it should have different access. The quickest idea is to stretch the bot's existing setup until it lets the newcomer in as well.

On Claude Platform, the sorter should get its own pair of resources. Both workloads authenticate through Workload Identity Federation with Idira Secure Workload Access (SWA), which issues each one a JWT-SVID, a short-lived token carrying its SPIFFE ID. The guideline is one federation rule for each Anthropic service account. A workload with different access therefore needs a new rule and a new service account.

The new rule sets `subject_prefix` to the sorter's full SPIFFE ID and targets the new account:

```json
"target": {
  "type": "service_account",
  "service_account_id": "svac_..."
}
```

The sorter's `ANTHROPIC_FEDERATION_RULE_ID` and `ANTHROPIC_SERVICE_ACCOUNT_ID` then hold the new IDs.